Task-specific cases are the first design rule for an eval's case set in Claude Academy's Introduction to Evals course. A case is an input with its expected answer, and making it task-specific means building it from your own real inputs. Sample data only shows how a model does on samples. More important than any single rule, the mix of cases should look like what production sends you.